Changing one button color in a birdwatching site's very long stylesheet used to be quick. Since the site's agent switched from Claude Fable 5 to Claude Fable 5.1, the same request takes longer and uses more output tokens, though the stylesheet looks correct afterward. The logs show the full file being written out again.

Claude Fable 5.1 is more likely than Claude Fable 5 to rewrite an entire text file where a targeted edit would do. Correctness is seldom the issue, because the resulting file is usually the same either way. The cost is in output tokens and time.

That penalty has two exceptions: a short file, or a change that touches most of the file. A one-line color change in a long stylesheet meets neither. An instruction asking for surgical edits, appended to the system prompt or the first user message, addresses it.